**The autonomous coding demo in claude-quickstarts takes forever. Can I make it build fewer features?**

Yes. The Autonomous Coding Agent Demo, the `autonomous-coding` quickstart in Anthropic's anthropics/claude-quickstarts repository, takes its feature count from a prompt file. Open `prompts/initializer_prompt.md` and change the "200 features" requirement to a smaller number for a faster demo.

That file is the prompt for the first session, in which the initializer agent reads `app_spec.txt` and creates `feature_list.json` with 200 test cases. The demo's README says the 200 figure is designed for comprehensive coverage and that building all 200 features typically requires many hours across multiple sessions. It offers 20-50 features as an example of a quicker demo.